**Q: Our runner image's managed settings file still has some old Amazon Bedrock config in it. It's harmless to leave there when we update Claude Code, right?**

Not necessarily. Before you update Claude Code self-hosted runners to v2.1.345 or later, delete Amazon Bedrock or Google Cloud settings from the runner image's managed settings file, unless you want sessions to bill your cloud account. Leftover configuration is exactly the case to clean up.

If billing your Bedrock or Google Cloud account is what you intend, the settings can stay. Either way, decide before the fleet-wide rollout, and try the update on one runner in a test environment first. Self-hosted environments are in public beta on Team and Enterprise plans.